**Console says Active, bucket is empty**

Two engineers at a parcel-tracking startup disagree. One points at the Claude Console, where their storage destination is labeled **Active**. The other points at the bucket itself, which holds nothing new. Both observations can be true at once.

In Enterprise Frontier Safeguards (EFS, in beta) on Claude Platform, customer-owned storage keeps Sealed Safety Data in a bucket in your own cloud account. **Active** means that at least one workspace is set to use the bucket, and the status can show before any objects arrive. It isn't proof that data is being stored.

The reliable check is to send test requests with no sensitive data and look for objects under `slab/`. For a Cloud Storage bucket:

```bash
gcloud storage ls gs://acme-claude-retention/8a3f2c1e-5b7d-4e9a-a1c6-2f4e8d0b7c35/safeguards-data/slab/
```

The engineers substitute their own bucket name and organization ID.